**How do I decide whether pre-warming Claude's prompt cache is worth paying for?**

Treat it as a trade. A pre-warm (a `max_tokens: 0` request to the Claude API) costs a cache-write charge now and buys lower time to first token (TTFT) on the next real request. It pays off only when all three conditions hold:

1. **Someone sees the latency.** Chat, voice and interactive products qualify, while background jobs don't.
2. **The shared prefix is large** enough that writing it cold is noticeably slow.
3. **There is a moment before traffic** to send it, such as app startup, worker boot, just after a deploy, or the start of a scheduled window.

A voice assistant with a big system prompt that warms on boot meets all three. A nightly background job fails the first.